The sandbox for a game-localization agent holds a studio's Claude token, and the developer is about to inject the studio's profile identifier too, so the agent can label each request with who should pay. She wonders whether charges will reach the studio without that label.

They will. Linked billing, in Claude Platform OAuth (a Beta Service), gives each linked customer an OAuth access token that can bill only that customer. On `/v1/messages` and `/v1/chat/completions`, the token alone does the billing: the `anthropic-user-profile-id` header isn't needed, and neither is `billing_policy`. In the Anthropic Python SDK, an ordinary call bills the studio:

```python
client = anthropic.Anthropic(auth_token=customer_access_token)

message = client.messages.create(
    model="claude-opus-5-6",
    max_tokens=1024,
    messages=[{"role": "user", "content": "Translate this quest text into French"}],
)
```

Keep `ANTHROPIC_API_KEY` unset in that sandbox, because some clients send the key instead.